An operations lead at a trading firm types, "give me a CSV of whatever shows our holdings," without knowing which document he actually needs. In the TRES Finance plugin for Claude Code, a blockchain accounting plugin, two skills share this request.

The `tres-report-create` skill triggers on any report creation request, including phrases such as "create a report", "generate a report", "export", "run a report" and "give me a CSV/XLSX of". His wording matches, but the report itself is unclear. For that case the skill tells Claude to use `tres-report-advisor` first, the plugin's skill that recommends the right TRES report, and then to return to `tres-report-create` to generate it. Once the report is settled, the create skill triggers the export, polls until it finishes, and returns the download link.